Marking important text, emphasizing terms and showing deletions use `highlight`, `underline` and `strikethrough`, all positioned by `rects`. Sticky comments use `note` and on-page text uses `freetext`, each with `x`, `y` and `content`. Boxing or circling a region uses `rectangle` or `circle` with `x`, `y`, `width` and `height`. Lines and arrows use `line` with `x1`, `y1`, `x2`, `y2`. A label like DRAFT uses `stamp`, which takes `x`, `y`, `label` and optionally `color` and `rotation`. With `image`, these make up the ten annotation types of the view-pdf skill in the pdf-viewer plugin.